**Reconciling partial text with the final event**

Fragments streamed during a Managed Agents preview (Claude API, beta, enabled by `event_deltas[]`) are not guaranteed to add up to the whole message, because delivery is best-effort and can halt partway. The full content comes in the buffered event, when one is produced. One id links the pieces: `event.id` on the opening `event_start`, `id` on the buffered event, and `event_id` on every fragment. The fragments themselves are events of type `event_delta`.